Two helper functions remain unwritten in a bus-route planner's Rust backend. One decides whether the agent may go ahead with an action, and the other carries out the app's own route lookup. The developer assumes that each needs a different signature.

They share one. When a program streams Claude Managed Agents (beta) session events over SSE (server-sent events) with the Anthropic Rust SDK, the developer supplies `approve` and `run_custom_tool`. Each takes the tool's name plus the tool's input as a `serde_json::Value`. That type comes from the `serde_json` crate, added with `cargo add serde_json`.

```rust
fn approve(name: &str, input: &serde_json::Value) -> bool { todo!() }
fn run_custom_tool(name: &str, input: &serde_json::Value) -> String { todo!() }
```

The `String` from `run_custom_tool` is sent back as the custom tool's result. As for `approve`, it asks a person or applies a rule, denies when nobody is watching the run, and never allows every paused call.